**My Claude Managed Agents run against MongoDB is finished. What do I tear down?**

The Claude Cookbook's MongoDB Atlas fraud-review example cleans up with three calls in Python. It archives the session, archives the environment, and then closes the database connection:

```python
client.beta.sessions.archive(session.id)
client.beta.environments.archive(environment.id)
mongo.close()
```

Here `client` is the Python SDK client, `session` and `environment` are the Claude Managed Agents resources used for the run, and `mongo` is the MongoDB connection. Both archive calls are under the SDK's `client.beta` namespace. The example leaves the agent itself unarchived, since agents are reusable across runs and archiving one is optional and permanent.